A litigator who wants the litigation-legal plugin to use their own risk bands and formats rather than working defaults is told that it takes 15 minutes. That time records actual severity × likelihood bands, the settlement-authority ladder (in-house) or fee economics (solo), the roster of outside counsel, a house brief style taken from an example brief called the seed brief, the privilege-log format, demand-letter templates and notes on the dispute landscape. The plugin's `/cold-start-interview` skill offers this as its full setup path.